`/auth/zoom/callback` is the route that Zoom redirects to in the Express.js OAuth example of the Zoom plugin's authentication guide, part of Anthropic's knowledge-work-plugins repository. Its first job is a check: it reads `code` and `state` from the query string and compares `state` with the value saved earlier in `req.session.oauthState`. A mismatch ends the request with HTTP 400 and the text "Invalid state". The authorization code is exchanged only after this check passes.

```javascript
app.get('/auth/zoom/callback', async (req, res) => {
  const { code, state } = req.query;
  
  // Verify state
  if (state !== req.session.oauthState) {
    return res.status(400).send('Invalid state');
  }
```